**I'm new to this. Does Windsor.ai for Paid Media have a separate piece for each ad network, and what are they called?**

The plugin, which Windsor.ai offers in the Claude marketplace, includes per-platform skills, each for analyzing and managing one network's ads through Windsor.ai. They include:

- `amazon-ads` handles Amazon Ads: Sponsored Products, Sponsored Brands and Sponsored Display.
- `chatgpt-ads` handles ChatGPT Ads, also called OpenAI Ads.
- `facebook-ads` handles Meta Ads on Facebook and Instagram placements.
- `google-ads` handles Google Ads.
- `linkedin-ads` handles LinkedIn Ads.
- `microsoft-ads` handles Microsoft Advertising, also known as Bing Ads.

One naming detail can mislead: the Meta Ads skill is called `facebook-ads`, although it covers Instagram placements as well.